An Azure administrator at a logistics firm hears that Claude for PowerPoint now returns HTTP 401 for the planning team. The Claude for M365 add-ins there use Foundry direct, calling the firm's Microsoft Foundry resource. A 401 means an invalid or expired token, and the fix depends on which of the two credential paths she deployed.

With the resource API key, she regenerates the key in Azure Portal, under Keys and Endpoint.

With keyless sign-in, where each user authenticates with a Microsoft Entra ID token, she confirms two settings. The Entra app must have the Azure Cognitive Services `user_impersonation` permission with admin consent, and `entra_scope` must be exactly:

```
https://cognitiveservices.azure.com/.default
```

She asks users not to log out until these checks are done, because logging out deletes saved Outlook conversations.